`overloaded`, `execution_time_exceeded` and `too_many_requests` are the capacity and timing error codes of the Claude API's advisor tool (beta). Each describes the advisor sub-inference, meaning the server-side run of the advisor model that the executor model consults. `overloaded` means that run hit capacity limits. `execution_time_exceeded` means it timed out. `too_many_requests` means it was rate-limited. All three arrive as the `error_code` of an `advisor_tool_result_error`, and none of them fails the Messages API request.